**Design note: keeping cross-model search benchmark scores comparable**

*Goal.* A Python harness on the Messages API, modeled on the Claude Cookbook's agentic search harness, runs the same question set against several Claude models using server tools (`web_search`, `web_fetch`, `code_execution`). A gap between two scores should reflect the models, so the design removes three other sources of difference.

*Decision 1: one judge for all runs.* Answers are scored by a grader model, which is configured separately from the model under test.

```python
MODEL = "claude-sonnet-5-5"
GRADER_MODEL = "claude-opus-4-6"
```

`MODEL` changes from run to run and `GRADER_MODEL` stays put. Letting the tested model do the grading would make its score incomparable with the score of any other model.

*Decision 2: grade the final answer alone.* The agent is instructed to wrap its answer in `<result>` and `</result>` tags, and the cookbook's `extract_result_tag()` helper hands only that part to the grader. Planning text and search summaries are excluded because they push up both false positives and false negatives.

*Decision 3: rule out throttling before accepting a low score.* A run can come in unexpectedly low without a single exception when server tools are being rate limited. The harness keeps a transcript for every question, and after a surprising result those transcripts are searched for code-execution cells that print `rate_limit_error` or `too_many_requests`.

*Response when throttling is found.* Concurrency is reduced, or Anthropic support is contacted for higher tool rate limits. Adding SDK client retries was rejected as a remedy, because the throttled API call returns HTTP 200 and the client has no failed request to retry.